The `id` field is required in every entry of `sshHostCommands`, the Claude Desktop setting for SSH connections whose host comes from a command. It holds up to 64 characters drawn from ASCII letters, digits, `.`, `_`, and `-`, and the first character is a letter or digit, as in `devbox`. Pick a value that no other entry in `sshHostCommands` or `sshConfigs` uses. Desktop keeps the connection's host under the `id`. If you change it, the connection starts over with no host, its machines keep running, and Desktop can still connect to them.